A dropdown in a weather analytics company's admin page lets staff pick where Claude runs for a Slack channel. Some picks fail, and the developer wants a useful hint beside the field.

The page sends `settings.environment_id` to the Claude Tag API, which is in beta for Claude Enterprise organizations only. Three values of `error.details.error_code` concern that setting:

| Code | Status | Hint to show |
| --- | --- | --- |
| `environment_not_found` | `404` | No environment or runner pool that the organization can use here has this ID. Correct the setting. |
| `environment_archived` | `400` | The environment is archived. Name an active one. |
| `runner_pool_restricted` | `400` | A restricted runner pool is involved. Ask an organization owner to make the change in claude.ai. |

The `404` needs care. With `environment_not_found`, the environment setting is what's wrong, so the ID in the request path stays as it is.